**Q: Can someone give me real examples of a "local" versus a "remote" MCP server? The labels are fuzzy to me.**

Two servers show the difference well. When Claude Desktop launches the MCP filesystem server, the server runs locally on the same machine because it uses the STDIO transport. This is commonly referred to as a "local" MCP server.

The official Sentry MCP server runs on the Sentry platform and uses the Streamable HTTP transport. This is commonly referred to as a "remote" MCP server.

In the Model Context Protocol (MCP), both are MCP servers, meaning programs that provide context to MCP clients. The labels describe where the program runs, and in these two examples local goes with STDIO and remote goes with Streamable HTTP.